A project coordinator at a manufacturing firm already has the wording for her quarterly report. Each quarter she pastes it into a word processor, adjusts the headings and exports the file, and she would like a script to produce the finished document.

Anthropic's PDF Skill (`pdf`) lets Claude create that file. The Claude Cookbook notebook "Claude Skills for financial applications" (October 15, 2025, Python) prompts it by writing out the document's full text under section headings and closing with a formatting instruction. An abridged version of its prompt looks like this:

```
Create a PDF document summarizing the quarterly reporting pipeline:
EXECUTIVE SUMMARY
This document summarizes the Q4 2024 business metrics generated through
our automated reporting pipeline.
KEY METRICS
- Revenue: $3.2M (15% QoQ growth)
NEXT STEPS
- Add automated email distribution
Format as a professional technical document.
```

She substitutes her own text under the headings and requests the Skill with `[{"type": "anthropic", "skill_id": "pdf", "version": "latest"}]`.